**Command naming conventions for Claude Code plugins**

The command naming conventions in the plugin-dev plugin's command-development reference cover slash commands bundled in Claude Code plugins and consist of four points. Names should be descriptive and action-oriented. They should avoid conflicts with common command names. Multi-word names should use hyphens. Finally, authors should consider prefixing a name with the plugin's name for uniqueness; this last point is offered as something to consider rather than as a firm rule.